# Recipe: showing a tool call while Claude is still writing it (PHP)

**Problem.** A warehouse console asks Claude about stock levels. The operator should see the tool's arguments appear in real time, and the program still needs a whole message to act on afterwards.

**Ingredients.** The recipe needs the Anthropic PHP SDK v0.5.0 or later, a client in `$client` and tool definitions in `$tools`.

**Base.** Open the stream with `createStream` on `$client->messages`, which takes camelCase named parameters such as `maxTokens`, and route all events into an accumulator:

```php
use Anthropic\Lib\Streaming\MessageAccumulator;

$stream = $client->messages->createStream(
    model: 'claude-opus-5-6',
    maxTokens: 64000,
    tools: $tools,
    messages: [['role' => 'user', 'content' => 'Check the stock level of item A-100']],
);

$accumulator = MessageAccumulator::forMessages();
foreach ($stream as $event) {
    $accumulator->accumulate($event);
    // live display goes here
}
if (!$accumulator->isComplete()) {
    throw new RuntimeException('The stream ended early');
}

$message = $accumulator->message();
echo $message->usage->outputTokens, "\n";
```

**Live display.** Tool input is streamed in fragments, each carried by an `InputJSONDelta`. At the marked line, when the event's delta is of that class, print the fragment:

```php
echo $event->delta->partialJSON;
```

Spell the property `partialJSON`, with `JSON` fully capitalized.

**Acting on the call.** Use the fragments for the screen only, and take the tool's arguments from `$message`, where they are already parsed. Validate them first, since tool input that isn't valid JSON is empty in the accumulated message.

**Variations.** A request without tools omits that parameter, as in `$client->messages->createStream(model: 'claude-opus-5-6', maxTokens: 64000, messages: [['role' => 'user', 'content' => 'Write a haiku']])`. A stream from `->beta->messages` uses `MessageAccumulator::forBetaMessages()` and the `Beta`-prefixed event and delta classes in `Anthropic\Beta\Messages`.